**Is archiving a memory store reversible?**

Archiving a Claude API memory store is a one-way step, with no way to undo it afterward. A memory store is a workspace-scoped container for agent memories, returned by the beta API as a `BetaManagedAgentsMemoryStore` object. To tell whether a given store has been archived, look for either an RFC 3339 timestamp, which marks when it happened, or `null`, which means it hasn't. The field that carries this value is `archived_at`.